`computer_20251124` is a computer use tool type that returns a 400, `does not support tool types: computer_20251124`, on several models. It fails on Claude Opus 5.6 and Claude Sonnet 5.6, on Claude Opus 5.5 when called through the Claude API, and on Claude Fable 5.2 and Claude Mythos 5.2 everywhere except Amazon Bedrock. Replace it with this definition:

```json
{"type": "computer_toolset_20260801"}
```

The replacement takes no beta header, no `name` and no display size. The agent loop must be updated for calls to the toolset's member tools.